# Prompt review: a renewal risk audit for Claude Cowork

**Submitted draft**

```
Tell me which of my Q3 renewals are at risk.
```

**Comment 1: no inputs are named.** Tell Claude Cowork to weigh product-usage trend, recent sentiment, and open exec commitments. With the inputs stated, the score stays explainable.

**Comment 2: no reasons are requested.** Ask for the signal that drove each score, so that every red account shows why it is at risk and someone can act on it.

**Comment 3: the scale is undefined.** Ask for red/yellow/green. Create a Cowork project from the renewal folder, which keeps the scoring rubric and the exec-commitment tracker attached, and put the team's own color definitions in that project. The scores will then match the language of the forecast call.

**Comment 4: no delivery format.** A spreadsheet captures one moment. Publishing as an artifact lets leadership open a single link, with filters for segment, owner, and risk.

**Comment 5: no follow-through.** Adding "for every red, suggest the next action and who runs it" turns the audit into the save plan as well.

**Revised prompt**

```
Audit my Q3 renewal book. For every account renewing in the next 90 days, score renewal risk red/yellow/green based on product-usage trend, recent sentiment, and open exec commitments. Explain the signal that drove each score, and publish it as an artifact I can share with leadership. For every red, suggest the next action and who runs it.
```

**Follow-up for the filters**

```
Publish that renewal-risk table as an artifact for sales leadership, filterable by segment and owner.
```